# Code review: Claude Code variables placed where they are ignored

A pull request adds this `env` block to a repository's Claude Code project settings file:

```json
{
  "env": {
    "CLAUDE_CODE_DISABLE_DANGEROUS_RM_TIMEOUT": "1",
    "CLAUDE_CODE_DISABLE_INLINE_SHELL_RM_PROMPT": "1",
    "CLAUDE_CODE_DISABLE_DEFERRED_TOOL_RESUME": "1",
    "CLAUDE_CODE_DISABLE_EARLY_KEY_GUARD": "1",
    "CLAUDE_CODE_DISABLE_FILE_MENTIONS": "1"
  }
}
```

**Verdict: changes requested.** None of the five lines takes effect here.

Claude Code ignores the first three in any settings `env` block, so they belong in the environment that launches `claude`.

- `CLAUDE_CODE_DISABLE_DANGEROUS_RM_TIMEOUT` (v2.1.281 or later) lifts the time limit and denials that `auto` and `bypassPermissions` modes apply to critical-path removals. Afterward, `auto` mode sends these removals to the classifier, and `bypassPermissions` mode shows an untimed prompt wherever Claude Code can show one.
- `CLAUDE_CODE_DISABLE_INLINE_SHELL_RM_PROMPT` (v2.1.288 or later) stops Claude Code from reading scripts handed to a shell with `-c`, such as `bash -c 'rm -rf ~'`, for critical-path removals. Targets that are shell variables or positional parameters in those scripts are still checked, and the other critical-path checks continue.
- `CLAUDE_CODE_DISABLE_DEFERRED_TOOL_RESUME` (v2.1.328 or later) skips a deferred tool call when you resume or continue with `-p`. Claude may still make the call again.

The last two are ignored in project and local settings, which includes this file.

- `CLAUDE_CODE_DISABLE_EARLY_KEY_GUARD` (v2.1.334 or later) removes a wait. When a mod's pane fills the terminal, a question prompt shown over it ignores most keys until you pause typing, except in screen reader mode.
- `CLAUDE_CODE_DISABLE_FILE_MENTIONS` (v2.1.299 or later) leaves `@` mentions of files and directories unexpanded, and Claude gets the paths with a note to read them using its file tools.

Delete the block. A developer who wants one of these behaviors can export it before launching:

```bash
export CLAUDE_CODE_DISABLE_FILE_MENTIONS=1
claude
```